**Private, per-project preferences for Claude Code**

Some instructions for Claude matter in a single project and are meant for you alone, which makes the project's `CLAUDE.md` the wrong place for them. Claude Code reads a second file in the project root together with `CLAUDE.md` for this purpose. You make that file by hand, and listing it in `.gitignore` is also your job. Its name is `CLAUDE.local.md`.